**Invites and workspaces in our org get managed by scripts that use an Admin API key. What should I look for in the Compliance API Activity Feed?**

Look for activities whose `actor.type` is `admin_api_key_actor`. That type appears when an organization admin uses an Admin API key (`sk-ant-admin01-...`) to manage users, invites, workspaces, or API keys. The actor carries `admin_api_key_id`, `ip_address`, and `user_agent`. The identifier field is named `admin_api_key_id`, whereas the `api_actor` type uses `api_key_id`, so read the right one for each. Using an Admin API key does not always yield `admin_api_key_actor`: when that key calls the Compliance API itself, the activity is logged as `api_actor`.